**Q: We're adding webinar support to an existing Zoom RTMS meeting integration. I figure the payload has a `webinar_uuid` I should sign with instead, but I can't find it. Am I missing a field?**

You aren't missing one: webinar RTMS payloads still use `meeting_uuid`, not `webinar_uuid`. The RTMS troubleshooting guide in the partner-built Zoom plugin, part of Anthropic's knowledge-work-plugins repository, calls this a common gotcha and traces it to expecting a webinar-specific UUID field.

According to that guide, the signature, connection flow and protocol for webinars are identical to those for meetings. Read `meeting_uuid` from the webinar payload and sign and connect the same way your meeting code already does.